A code-review bot needs to see a dataset, a settings file and a script together. Its author has been concatenating all three into one text blob with separator lines, which loses the folder structure.

A Claude Managed Agents (beta) session can mount many uploaded files in its sandbox, with one entry per file in the `resources` array passed at session creation. Each entry has `type` set to `"file"`, a `file_id` from the Files API, and optionally a `mount_path`. In Python:

```python
resources = [
    {"type": "file", "file_id": "file_abc123", "mount_path": "/data.csv"},
    {"type": "file", "file_id": "file_def456", "mount_path": "/config.json"},
    {"type": "file", "file_id": "file_ghi789", "mount_path": "/src/main.py"},
]
```

Parent directories such as `src` are created automatically under `/mnt/session/uploads`. Each session supports at most 500 files, so a project larger than that cannot be mounted file by file in one session.